**Q: For our nightly scripts I was going to make a shared Claude Console login called "automation." Is there a cleaner option?**

Use a service account (`svac_...`). It is a named, non-human identity in your Anthropic organization, with no email, no password, and no Console login. It serves as the principal that a service account key or a Workload Identity Federation token acts as.

This also differs from handing the scripts a workspace API key. A workspace API key *is* a credential, while a service account *has* credentials. Since each workload authenticates as a named service account, it's easier to audit which workloads acted as which account.